In its job costing rules, the payroll-prep skill of Anthropic's small-business plugin covers timesheet hours that have no job assigned. Claude sends those hours to unallocated labor and does so visibly, so that the owner can see how much is drifting there. The skill adds that a large unallocated bucket is itself worth reporting.